**A workspace that is open in Slack but that a lookup rejects**

You might be looking at a workspace in Slack while a Claude Tag lookup by its Slack ID fails with an error. Two causes fit: your organization doesn't own the workspace, or it is among the Enterprise Grid workspaces that aren't set up, meaning Claude Tag has no settings record for them. The beta Claude Tag API, offered to Claude Enterprise organizations only, treats unowned channels and workspaces exactly like nonexistent ones. In each of these situations, the status code is `404`.